**Questions and answers on the Customer.io connector for Claude**

*What is it?*
It is a connector in the Claude marketplace that gives Claude read, write, and delete access to a user's Customer.io accounts and workspaces through OAuth. Its listing summarizes the job this way: "Create automations, segments, and emails, analyze campaign performance, and manage customer data in your Customer.io workspace."

*Does a team need a Customer.io account before starting?*
An existing account is not required. Someone new to Customer.io can create the account in the course of connecting it to Claude.

*Is it limited to messages and audiences?*
No. The listing also includes technical setup among the things Claude can do today. Claude can set up integrations with the user's data warehouse, CRM, and other tools, and it can add the SDKs to the user's apps.

*How many tools does it expose, and what are they called?*
There are nine, and every name begins with `cio_`. Three end in `_api`: `cio_read_api`, `cio_write_api`, and `cio_delete_api`. Two concern skills: `cio_skills_list` and `cio_skills_read`. The other four are `cio_schema`, `cio_auth_status`, `cio_feedback`, and `cio_prime`.